**`left_mouse_down`, `left_mouse_up`, `screenshot`, `cursor_position`**

`left_mouse_down`, `left_mouse_up`, `screenshot` and `cursor_position` are the four tools in the beta computer toolset (Python and TypeScript SDKs) whose input has no fields. The SDK still defines an input type for each, so their driver methods take a context and an `input` just as other tools do. TypeScript imports those types from `@anthropic-ai/sdk/resources/beta`. In this example, `display` is your own desktop wrapper.

```typescript
protected override async screenshot(
  ctx: BetaToolsetCallContext,
  input: BetaComputerScreenshotInput
): Promise<BetaScreenshotResult> {
  return { data: await this.display.pngBase64(), mediaType: "image/png" };
}
```